**Quick startup and local scripts for a Windows display hook in Claude Code**

Two things matter when Claude Code launches a PowerShell script as a hook on Windows: the script must be allowed to run, and it should start quickly. Skipping the PowerShell profile speeds up the start, which is the job of `-NoProfile`. Permission to run the local file comes from `-ExecutionPolicy Bypass`, though Group Policy can still block it. A MessageDisplay command handler passes both flags like this:

```json
{
  "type": "command",
  "command": "powershell.exe",
  "args": ["-NoProfile", "-ExecutionPolicy", "Bypass", "-File", "${CLAUDE_PROJECT_DIR}/.claude/hooks/plain-display.ps1"]
}
```